**Q: I've used a few CRMs but not this one. Where would I look in Salesforce to see whether a user is active, and what a marketing campaign cost?**

Those live on the `User` and `Campaign` sObjects, Salesforce's record types. The `salesforce-api` skill reference in Anthropic's `claude-tag-plugins` repository names these common `User` fields: `Name`, `Email`, `Username`, `Alias`, `IsActive`, `ProfileId` and `UserRoleId`. For `Campaign` it names `Name`, `Type`, `Status`, `StartDate`, `EndDate`, `IsActive`, `BudgetedCost` and `ActualCost`. `IsActive` therefore shows up on both objects, and a campaign has one field for the budgeted cost and another for the actual cost. In SOQL, the Salesforce query language:

```
SELECT Name, Status, BudgetedCost, ActualCost
FROM Campaign
```